A scheduling assistant running on Claude Managed Agents may learn where its user is only after the session has started. The application can supply that fact as system context, which then applies to the accompanying turn and later turns. In Python, it builds a `system.message` event with one text item and passes it, with the session ID, to the beta method `client.beta.sessions.events.send`:

```python
events = [{
    "type": "system.message",
    "content": [{"type": "text", "text": "The user's current timezone is America/New_York."}],
}]
client.beta.sessions.events.send(session.id, events=events)
```

On an unsupported primary model such as Claude Sonnet 5, the event is rejected.